**Q: I'm new to the Agent SDK in Python and have two plugin folders, one inside my project and one elsewhere on my machine. How do I write both of them down?**

Write a list containing one dict per plugin. Each dict follows `SdkPluginConfig`, the Python Agent SDK's type for plugin loading:

```python
plugins = [
    {"type": "local", "path": "./my-plugin"},
    {"type": "local", "path": "/absolute/path/to/plugin"},
]
```

Relative and absolute paths can sit in the same list, so the folder in your project can use the first style and the other folder the second. Every `path` points at a plugin directory. Keep `type` set to `"local"` in each entry, since only local plugins are currently supported.